Kwame maintains a warehouse app that sends Claude Opus 5.5 both quick label checks and tricky routing questions. To hurry the easy ones along, he has been appending "don't overthink this" to the prompt.

The Claude API has a request setting for this, called effort, which is one of the levers for tuning latency. It is set per request through `output_config`, so each call can carry its own level. In the Python SDK:

```python
request["model"] = "claude-opus-5-5"
request["output_config"] = {"effort": "low"}
```

The Claude Cookbook's latency optimization notebook tests three levels: `"low"`, `"medium"` and `"high"`. Medium is the default effort of Claude Opus 5.5, and it is the notebook's baseline, written as `output_config={"effort": "medium"}`. Kwame can run his label checks at each level and keep the fastest one that still meets his accuracy bar.